The `merge:<other>` verdict in Anthropic's single-agent-loop-kit audit applies when two subagents chain on each other's output, read the same data, or run together in most traces. Both inventory rows get it, each naming the other. The kit calls a merge cheap and fairly safe because the main agent changes least, with one entry in its list instead of two, and a merge removes a handoff and the summary lost in it. A pair is ranked by the busier of the two. If both subagents are thin, the plan can fold the pair into the main agent in one change instead of merging first.